**If my product hosts Claude Code, whose credentials do the end users run on, and who gets the bill?**

Each end user brings their own credentials and pays for their own usage, unless you and Anthropic have mutually agreed otherwise. A user can authenticate in one of three ways:

- their own Anthropic API key
- their own Claude subscription plan credentials
- their own credential for a third-party inference provider: Amazon Bedrock, Google Cloud's Agent Platform, or Microsoft Foundry

Billing goes directly to that end user. It falls under the user's own agreement with Anthropic or, when they use a third-party provider, under their agreement with that provider. As the hosting company, you may not pay for, resell, or intermediate the usage for them.